A smart-home controller on the Claude API hides its door-lock tool in guest mode and describes newly paired gadgets as fresh tools. Its developer sends two beta headers on every Messages API call, assuming that switching existing tools and defining new ones are enabled separately.

One header is enough. `inline-tools-2026-09-15` turns on tools defined by value in a `role: "system"` message, and it also covers `tool_addition` and `tool_removal` blocks that refer to a tool by name. A request carrying it has no need for `mid-conversation-tool-changes-2026-07-01`. In the Python SDK, with a model such as `claude-opus-5-6`, pass this to `client.beta.messages.create`:

```python
betas=["inline-tools-2026-09-15"]
```

Tool changes are in beta. The inline header is accepted on the Claude API, Claude Platform on AWS, Claude Models on Google Cloud (Anthropic managed) and Microsoft Foundry. Amazon Bedrock and Claude Models on Google Cloud (Google managed) are listed only for `mid-conversation-tool-changes-2026-07-01`.